**The same session twice in a single run**

A user keeps working in a cloud Cowork session while your activity poll of the Claude Compliance API is paging, and that session shows up on two pages. Repeats also come from the deliberate overlap between consecutive runs. A Claude Enterprise export should retain the most recent entry and retrieve the transcript once more, whether or not `updated_at` moved. Messages already stored will come back with that transcript. Both kinds of duplicate are resolved by matching on `id`, first the session's and then each message's.